**Q: Two teams here run MCP tunnels in Claude Enterprise with different certificate setups. Does each team look somewhere different for the connect token's expiry?**

They look in the same kind of place. The connect token is handled identically under all three certificate options: setup token, your own CA, and your own server certificate. Its expiry date appears on the tunnel's page in claude.ai, which an Owner or Primary Owner opens from **Organization settings > Tunnels**.

The required action is also shared: replace the connect token before that date, since requests through the tunnel fail when it expires. Deploy the new token before an Owner revokes the old one. The teams' procedures differ only for the server certificate and the certificate authority (CA).